A developer of a real estate analytics dashboard hears that Claude can run code to trim fetched listing pages before reading them. He assumes he must declare a separate tool for running code and starts looking for its definition.

He can skip that step. The capability is dynamic filtering, part of the web fetch tool from version `web_fetch_20260209` onward. It does run on the code execution tool, but the API switches code execution on automatically for the request. The `tools` array of his Messages API call needs no code execution entry, so this Python SDK argument is enough:

```python
tools=[{"type": "web_fetch_20260318", "name": "web_fetch"}]
```

Dynamic filtering works with Claude 4.6 and later models and Claude Mythos Preview. On Microsoft Foundry, deployments hosted on Anthropic support it, while those hosted on Azure offer only the basic `web_fetch_20250910`.